**Q: How does the ip-legal setup interview tell whether I'm new, half finished, or already done?**

The cold-start-interview skill of the ip-legal plugin (anthropics/claude-for-legal) tells Claude to read the practice profile at `~/.claude/plugins/config/claude-for-legal/ip-legal/CLAUDE.md` and act on its state:

- **File missing:** start the interview.
- **Contains `<!-- SETUP PAUSED AT: -->`:** greet the user and offer to resume from that section.
- **Contains `[PLACEHOLDER]` or `[Your Company Name]` markers but no pause comment:** the template was never completed, so offer to start fresh or resume where the placeholders begin.
- **Populated, with no placeholders and no pause comment:** the plugin is already configured, so skip the interview unless `--redo` is passed.